Tool use on the Claude API raises three questions in a cost profile built from code. How many tokens do the tool schemas occupy? Does each request truly need the full set of tools? And as the agent loop runs more turns deep, do bulky tool results pile up in the context? The first two concern the tool definitions, and the third concerns the loop, where the profile also notes the number of turns.